When an agent in Claude Managed Agents completes its turn normally, the idle event on the session stream reports `end_turn`. Three other outcomes produce an idle event too: waiting for input from the client gives `requires_action`, failing terminally gives `retries_exhausted`, and pausing at the spend cap gives `budget_reached`. All four are read from the same place, `stop_reason.type` on `session.status_idle`, which is `event.stop_reason.type` in TypeScript SDK code that iterates over the stream.